# Code review: a bash script that collects federation rule names

A teammate submitted this script, which calls the Claude API's List Federation Rules endpoint (beta organization API) to print the name of every unarchived workload identity federation rule:

```bash
curl "https://api.anthropic.com/v1/organizations/federation_rules?limit=500" \
    -H 'anthropic-version: 2026-10-21' \
    -H "Authorization: Bearer $ANTHROPIC_API_KEY" | jq -r '.[].name'
```

**Comment 1: `limit=500` is out of range.** The `limit` parameter sets results per page and runs from 1 to 100, with a default of 20. Use 100 at most.

**Comment 2: The `jq` path assumes a bare array.** The response is an object. The `BetaFederationRule` objects sit in its `data` array, next to `next_page`, which is a string or null.

**Comment 3: One request is not enough.** Loop, passing each response's `next_page` cursor as `page`, and stop when it is null.

**Comment 4: Note the credential.** The URL and headers match the standard curl call, but `$ANTHROPIC_API_KEY` must hold an OAuth access token with the `org:admin` scope. Admin API keys are not accepted.

Revised version:

```bash
# ANTHROPIC_API_KEY holds an org:admin OAuth access token
page=""
while :; do
  args=(--data-urlencode "limit=100")
  [ -n "$page" ] && args+=(--data-urlencode "page=$page")
  resp=$(curl -sG https://api.anthropic.com/v1/organizations/federation_rules \
    "${args[@]}" \
    -H 'anthropic-version: 2026-10-21' \
    -H "Authorization: Bearer $ANTHROPIC_API_KEY")
  echo "$resp" | jq -r '.data[].name'
  page=$(echo "$resp" | jq -r '.next_page // empty')
  [ -z "$page" ] && break
done
```

The `// empty` expression turns a null cursor into an empty string, which ends the loop.